**Two valid allow lists, zero reachable hosts**

Allowing only `example.org` for a helper while the session's agent allows only `example.com` leaves no host that both lists cover. Claude Managed Agents (beta) does not remove the web tool from that helper in the multiagent session. It still offers `web_search` or `web_fetch`, states the condition in the tool description that the model reads, and fails all calls with a `url_not_allowed` error containing `no domain is permitted`. Choosing the helper's `allowed_domains` from within the session agent's list, such as `docs.example.com`, avoids the failure.